**1280x720 as a baseline resolution for computer use**

1280x720 is the baseline resolution to try when click accuracy with Claude's computer use tool is consistently poor. The computer use tool lets Claude operate a desktop through screenshots plus mouse and keyboard actions that your application runs. Persistently low accuracy most likely means the resolution is too low. The same 1280x720 size is also one of two recommended for general desktop tasks, along with 1024x768.